`output_config.effort`, the effort setting of a Claude API request, has two cache-safe uses. Setting it explicitly to the model's default is equivalent to omitting it and does not invalidate the prompt cache. On models that support per-message effort, an effort change carried in a `role: "system"` message inside `messages` leaves the cached prefix intact. Other changes to the value can invalidate message blocks and, on some models, the tool and system caches as well.